Diego administers the proxy that sits in front of several Model Context Protocol (MCP) servers. When the proxy finds a malformed routing header, he is unsure whether it must build a full JSON error body the way the servers behind it do.

Under SEP-2243, the MCP proposal from 2026-02-04 that mirrors JSON-RPC fields into HTTP headers on the Streamable HTTP transport, it does not have to. Intermediaries, meaning network components such as proxies, gateways and load balancers, MUST return an appropriate HTTP error status for validation failures, for example `400 Bad Request`. They are not required to return a JSON-RPC error response. MCP servers carry the heavier duty: they MUST send a JSON-RPC error with code `-32001` (`HeaderMismatch`).

Diego configures the proxy to answer with a plain `400 Bad Request`. SEP-2243 is Final and stands as a historical record; later changes appear only in the current specification, which is authoritative.